`/legal-builder-hub:related-skills-surfacer` is a command in Anthropic's Claude for Legal that helps a user find a better match when an installed plugin doesn't do what is needed. The project's QUICKSTART.md suggests it in its troubleshooting list. As an alternative for the same problem, the guide recommends opening the plugin's README and checking the part titled "What this plugin does not do."